A team that resells Claude inside its contract-review software is preparing to offer customers Anthropic's Enterprise Frontier Safeguards (EFS). One engineer copies a sample that downloads the list of customers who qualify, runs it in a project whose dependencies were pinned months ago, and starts debugging credentials when it doesn't work.

The version of the tooling is the first thing to check. On Claude Platform, the samples for downloading the EFS eligibility list and for marking a customer as eligible need the latest version of the client SDK or of the `ant` CLI. A platform that offers EFS to its customers should update whichever of the two it uses before trying any other fix. Once the SDK or CLI is current, the engineer can rerun the sample and look at causes such as credentials or accepted terms if an error remains.